Most services behind a warehouse-robot dispatch console take a region setting, and its developer wants the Claude calls to follow the same pattern. The question is which Google Cloud route to Claude offers that choice.

Claude Models on Google Cloud (Google managed), run by Google on its Agent Platform, accepts a global, multi-region, or regional endpoint. Its hosts are:

```text
aiplatform.googleapis.com
aiplatform.us.rep.googleapis.com
aiplatform.eu.rep.googleapis.com
{region}-aiplatform.googleapis.com
```

In the last pattern, `{region}` is a placeholder that goes in front of `-aiplatform`, joined by a hyphen. In the middle two, `us` or `eu` comes after `aiplatform`, so one string template cannot build all four hosts.

Claude Models on Google Cloud (Anthropic managed) works differently: its location is `global`, and requests go to `claude.googleapis.com`. A console that needs a multi-region or regional endpoint uses the Google managed offering.